**Where to look for broken `type()` calls after moving to Java SDK v3**

Reading a required, single-valued type on Claude Java SDK v3 (API version `2026-10-21`) yields JSON and no longer an enum. The old accessor `type()` is gone, along with nested enums such as `BetaManagedAgentsTextBlock.Type` and its lone member `TEXT`. Start your search in code that uses the beta packages `sessions`, `agents`, `vaults`, `environments`, `memorystores`, `deployments`, `deploymentruns`, `dreams`, and `userprofiles` under `com.anthropic.models.beta`, since nearly every case is there. The replacement accessor is `_type()`, and its return type is `com.anthropic.core.JsonValue`.